**Worked example: taking the Claude Financial Data Analyst to sports data**

Consider a developer who wants to study a team's statistics with the Claude Financial Data Analyst, a quickstart from Anthropic's claude-quickstarts repository. The application is primarily designed for financial analysis, but its README names sports performance tracking as one field that the assistant can be adapted to. The other four are environmental data analysis, social media analytics, educational progress tracking, and health and fitness monitoring with data from wearables.

**Checking the files.** The developer holds a .csv file of athlete performance data and a scanned PDF of an older report. The .csv file falls among the supported text and code formats, alongside .txt, .md, .html and .py. The scanned PDF is ruled out, because the application supports only regular PDFs with text.

**Mapping the work.** The README describes three kinds of financial task, and each has a counterpart in this project.

1. Data extraction and analysis means uploading financial documents, extracting key metrics and analyzing trends and patterns. Here the upload is the athlete data, and the trends sought are in team statistics.
2. Visualization creation means generating charts, customizing them and comparing multiple metrics. Here the developer asks for visualizations of the key performance metrics.
3. Interactive analysis means asking questions about the data, requesting specific visualizations and getting detailed explanations. Here the developer follows up in chat on a pattern that one of the charts shows.